A data engineer's script posts to `/v1/messages` on the company's Claude apps gateway and includes an extra body field, `amazon-bedrock-guardrailConfig`. The gateway rejects the call with a 400.

The Amazon Bedrock upstream serving her requests has `guardrail_trace: true` in `gateway.yaml`. That setting, available with Claude Code v2.1.314 or later on the gateway server, logs which guardrail filter fired. On an upstream that sets it, the gateway answers 400 to any `/v1/messages` request whose body contains an `amazon-bedrock-*` field. A Bedrock upstream with a `guardrail` block also answers 400 to such fields.

The fix is on the client side: she removes every field whose name begins with `amazon-bedrock-` from the request body and sends it again.